Before bundling a script into a custom Agent Skill for the Claude API, check two things: that it imports only pre-installed packages and that it never contacts an outside service. A script that geocodes addresses through a web API, for example, cannot work, and neither can one that fetches a dependency as it starts. Expect a new, isolated environment per request too, unless you pass an existing container's ID. All of these limits belong to the code execution container, which is where Skills run.